An operations lead at a furniture retailer is comparing ways for his team to run customer questionnaires through Claude. Before recommending one, he asks for the complete list of actions it exposes, so that he can check the names against what his team does each week.

The SurveyMonkey plugin in the Claude marketplace lists 20 tools:

```
add_page
add_question
create_survey
create_weblink_collector
delete_question
edit_question
generate_survey_plan
get_page
get_pages
get_question
get_question_types
get_questions
get_response_count
get_responses
get_server_info
get_survey
reorder_questions
search_surveys
update_survey
get_response_summary
```

These 20 names sit under the heading "Tools" at claude.com/marketplace/plugins/surveymonkey. Ten of them begin with `get_`, and the other ten begin with `add_`, `create_`, `delete_`, `edit_`, `generate_`, `reorder_`, `search_` or `update_`. The listing describes the plugin's purpose as "Design surveys, collect responses, and analyze results," which is the scope he can compare with his team's routine.